`group.service_tier` and `group.speed` describe how usage was served, in rows from the Claude API's beta Get Cost By Dimension endpoint (`GET /v1/organizations/analytics/cost`). `service_tier` is one of `batch`, `flex`, `flex_discount`, `priority`, `priority_on_demand`, or `standard`, and it is null for usage with no service tier, such as code execution. `speed` is the inference speed mode, either `fast` or `standard`. Each field is null unless its own name is in `group_by[]`.